Dina Mehta was tidying up her Claude Code plugins before a conference demo. One of them had stored data she might want again, and she assumed uninstalling would remove only the plugin and leave that data alone.

By default it doesn't. When `claude plugin uninstall` removes a plugin's only remaining installation, it also deletes the plugin's persistent data directory. That default suits someone getting rid of a plugin they no longer trust, but it would cost Dina her data.

To keep the directory, she can add `--keep-data`, one of the cases in which Claude Code preserves it, and pass the `--scope` she installed the plugin at:

```bash
claude plugin uninstall <plugin> --scope <scope it was installed at> --keep-data
```

She should then restart any open sessions, which still run the plugin.